Gzip compression is the default for the requests in which the Claude API delivers OpenTelemetry spans to a destination, and each compressed request is marked with `Content-Encoding: gzip`. Four response codes trigger a fallback: `400`, `406`, `415` and `422`. After receiving one of them for a compressed request, the API immediately resends the same spans uncompressed. Later requests to that destination then usually go without compression for about a day.